`findMotifsGenome.pl` is the tool that the bio-research plugin's nf-core/atacseq 2.1.2 reference (anthropics/knowledge-work-plugins) uses for motif analysis, as a downstream step after the pipeline has finished. The command takes `consensus_peaks.bed`, the file of peaks merged across replicates, followed by `hg38`, `motifs/` and the option `-size 200`:

```bash
findMotifsGenome.pl consensus_peaks.bed hg38 motifs/ -size 200
```